Priya edits her prompts in Claude Code with vim-style keys, and her fingers keep typing `jj` to leave INSERT mode, the way they do in her usual editor. She ends up with stray letters in the prompt and has to reach for Escape anyway.

The Claude Code setting `vimInsertModeRemaps` covers this habit. It maps a two-key sequence typed in INSERT mode to Escape while vim editor mode is active. Priya adds it to her user settings file, `~/.claude/settings.json`:

```json
{
  "vimInsertModeRemaps": {
    "jj": "<Esc>"
  }
}
```

The key is unset by default, so no such sequence exists until she defines one. It also has no effect unless the `editorMode` setting is `"vim"`, which she should check first if `jj` still types two letters. Only user or managed settings can hold it.